Where will you actually build? That question should be settled before claiming credits, because only support can change the destination afterward. A plan can't feed two organizations, and an organization can't collect from two plans. If no organization exists yet, set one up during the claim flow or beforehand at platform.claude.com. These rules govern linking a Claude Console organization to a Claude Max, Ultra, or Team plan for its included API credits.